An internal operations agent carries many tools and only occasionally needs the web. Its developer uses tool search and wants the browsing capability deferred, so he marked just `navigate` and `screenshot` and left the rest alone.

That partial setting breaks a rule of the browser use tool (`browser_toolset_20260801`) on the Claude API. The relevant field is `defer_loading`, which is set per member inside the entry's `configs` object and defaults to `false`. A member is one operation in the toolset. The field controls whether the toolset's definition is deferred for tool search, and it must resolve to the same value on every enabled member.

If the four optional members (`file_upload`, `javascript_exec`, `read_console`, `read_network`) stay disabled, deferring the toolset means setting `"defer_loading": true` on all of the other 27 members. Any optional member he later enables has to resolve to that same value as well.